**Q: Where do the index names and settings for the claude-cookbooks MongoDB fraud-review agent live?**

Look in `config.py`, a module of the `managed_agents/mongodb_on_cma` package in Anthropic's claude-cookbooks repository. That package is the setup boilerplate imported by the "Fraud Review Agent with MongoDB Atlas and Claude Managed Agents" notebook. The module contains three kinds of thing: tunables, index names, and a check of the MongoDB server version, which is named `supports_rank_fusion`. Creating the indexes is a separate job that belongs to `tools.py` in the same package, which builds the vector and Atlas Search indexes.